An application that exposes its own operation to Claude, such as a database query, needs to learn which tool Claude wants and with what inputs, and then needs a way to report the output. On the Claude API, the tool name and a JSON object of arguments arrive in the response inside a `tool_use` block. After running the operation, the application places the output in its next request as a `tool_result` block.